Birdwatchers submit sightings to a verification service, and each sighting opens its own Claude API conversation beginning with the same long field guide. Automatic prompt caching is switched on, yet savings are disappointing.

Automatic caching only amortizes within one conversation, and used alone it can in some cases be a pure surcharge. This workload is many independent conversations sharing a static prefix, which calls for an explicit breakpoint: a `cache_control` marker placed on the field guide in the system prompt, ahead of the per-sighting details. Explicit breakpoints also fit when prefix layers change at different rates, such as a fixed guide followed by a seasonal species list.

In the worked example in Anthropic's cookbook, one explicit breakpoint on the static system prefix roughly halved cost per task across a queue of independent tasks. Treat that figure as a direction, not a guarantee.